**Q: Surely Stairwell had to describe the structure of its API output before Claude could make sense of it?**

It didn't, according to Ben Smith, Stairwell's VP of Engineering. A schema is the description of how a response's data is structured, and Smith said the team skipped that step: "We didn't have to tell Claude the schema of our response. We just pasted the API call results into it and said 'Can you summarize this in English?' and it does a really good job." So the input was the API call results plus a one-line request. This is Smith's report of Stairwell's own use, published in Anthropic's case study on the cybersecurity company, which refers to Claude without a model version.